**Maximum session length**, the Claude for Government limit on how long a member stays signed in even while active, is always measured from the moment the member originally signed in. A session that is already older than a newly set maximum therefore ends as soon as it picks up the change, and the member is prompted to sign in again. Your identity provider decides whether that sign-in asks the member to authenticate again or passes them straight through.